**Before I add "Log in with Claude", do I need to open up our CSP for an Anthropic CDN?**

Displaying the button takes no Anthropic host in your Content Security Policy. The Claude button for Claude Platform OAuth (beta) is an `<a>` element that holds the logo itself as an inline `<svg>`, and you place that element wherever the button should appear:

```html
<a class="claude-button" href="/auth/claude">
  <!-- the Claude logo <svg> is written inline here -->
  Log in with Claude
</a>
```

Two other policy points are separate from the logo. Where inline styles aren't allowed, the button's CSS rules go in your style sheet. Where the button submits a form and the policy has a `form-action` directive, that directive needs `https://auth.claude.com`.